**Two ways a request can lead Claude to a page**

*Building a competitor-tracking assistant on the Messages API with `claude-opus-5-6`. Analysts sometimes paste addresses and sometimes just say "look at Acme's pricing page." Which of those works with web fetch?*

Both can. The web fetch tool runs when a request points at a specific page or document. A URL in the conversation does that, and so does a URL returned by an earlier tool result. A resource that is only named, whether an article, README, pricing page or documentation section, is also fetchable, on one condition: the web search tool must be enabled next to web fetch, because Claude has to locate the page before retrieving it. For analysts who skip the link, include both tools in the request.